# Decision guide: keeping an MCP server's tools away from members of the Claude for Microsoft 365 add-in

When members sign in to Claude for Microsoft 365 (the add-in for Excel, PowerPoint, Word, and Outlook) through the Enterprise Admin Console, the add-in can use MCP servers listed under "Managed MCP servers". Start from the outcome you want.

**Nobody should have the server.** Remove it in the console. It is then withheld from all members, in the add-in and in Claude Desktop alike.

**One group shouldn't have the server.** Set a server list in that group's permission policy and leave the server off it. This also covers both the add-in and Claude Desktop. Check overlapping memberships: someone who also belongs to a group whose policy selects the server keeps it, unless a tool rule removes it from the add-in.

**Members should keep the server but lose the shortcut that skips approval.** The console has no setting for this. The add-in asks before each tool call on an approval card, and that card carries an "Always allow" button, for example "Always allow FactSet tools", which covers all of the server's tools. You can't take the button off the card. If members shouldn't reach those tools, withhold the server.

**A tool policy looks like a middle path.** It isn't one in the add-in. The add-in can't apply tool rules, so it doesn't connect to a server with any tool policy rule in the console, even a rule set to "allow". The server disappears from the add-in entirely.

Be careful when deleting a rule to restore a server. Claude Desktop uses the same rules, so a tool that was "blocked" can then run in both Claude Desktop and the add-in.